The Code w/ Claude 2026 session titled "Memory and dreaming for self-learning agents" walked through two topics. The first was the set of design considerations for memory architectures. The second was dreaming, and how it does two jobs on memory between sessions: it verifies the memory and it enriches it. Both topics belonged to the session's wider theme of turning Claude Managed Agents into self-learning systems.